**We're a HIPAA-ready organization moving Claude Desktop off our cloud provider. Some status files list `skills` as pending and others don't. Which ones are done?**

The difference depends on the Claude Desktop version. In a HIPAA-ready organization migrating to Claude Enterprise, Claude Desktop 18.19841.0 and later doesn't leave the `skills`, `plugins`, and `marketplaces` steps in the `pending` list of `history-import-status.json`, the per-user migration status file.

On versions before 18.19841.0, the entry stays `in_progress` with `skills` in `pending`, and `plugins` and `marketplaces` may be listed there as well. Treat one of those older entries as finished when `pending` holds nothing beyond those steps. If another step name appears, such as `sessions` or `projects`, that entry hasn't finished.